**MCP prompts are user-controlled**

Prompts are one of the three core primitives of a Model Context Protocol (MCP) server, along with tools and resources. A prompt is a predefined workflow, and users decide when to trigger it. They do so through direct actions such as clicking a button, selecting a menu option or using a slash command. Tools differ in being controlled by Claude, and resources differ in being controlled by application code.